**Google Cloud service account keys on the self-hosted Agent Proxy**

A Google Cloud service account key is stored for Claude Code's self-hosted Agent Proxy as the key file, in JSON or base64 on one line. Its secrets file entry's `allowed_hosts` must list `oauth2.googleapis.com` and the hosts the tokens go to. Those can be hosts behind Identity-Aware Proxy (IAP), for which the Agent Proxy creates ID tokens from the key.

```yaml
example-gcp-key:
  material: file:/etc/agent-proxy/secrets/example-gcp-key
  allowed_hosts: [oauth2.googleapis.com, app.example.com]
```